**Keys in the Claude Docs list of doc tabs (opened from the doc tabs button)**

The list of doc tabs that the doc tabs button opens in Claude Docs has these keys. Down arrow and Up arrow go to the next or previous doc tab or heading, while Home and End jump to the first or last item. Right arrow and Left arrow show or hide the rows under a doc tab: its subtabs, plus any headings listed under the doc tab you're on. Return (Enter on Windows) or Space opens the doc tab and moves into it, or moves to a heading in the text. Escape closes the list.